**curl example for an Access Transparency consistency proof?**

This request to Anthropic's Compliance API asks the transparency log (beta) to prove that its latest signed checkpoint extends an earlier checkpoint of tree size 1180:

```bash
curl --fail-with-body -sS -G \
  "https://api.anthropic.com/v1/compliance/transparency_log/consistency" \
  --data-urlencode "from=1180" \
  -H "x-api-key: $ANTHROPIC_COMPLIANCE_ACCESS_KEY" \
  -H "anthropic-version: 2026-10-21"
```

Replace `1180` with the tree size of the checkpoint you kept. The key in `x-api-key` is the same one, with the same scope, that you use for the Activity Feed, and the version header is `anthropic-version: 2026-10-21`.